# Worked example: connecting Claude Desktop on 3P to Claude Platform on AWS

Priya administers Claude Desktop on 3P for a team that uses Claude Platform on AWS. The managed-configuration keys for that service are strings and have existed since version 19.9903.0.

She begins with the workspace. In the AWS Console she opens Claude Platform on AWS > Workspaces and copies the ID into `inferenceAnthropicAwsWorkspaceId` ("Workspace ID"), which determines the workspace that usage is billed to. She then sets `inferenceAnthropicAwsRegion` ("Workspace region") to the AWS region of that workspace.

For a first test she considers `inferenceAnthropicAwsApiKey` ("AWS API key"). The key she already holds came from the Claude Console, and Claude Console keys do not work in this setting. She generates a new one in the AWS Console, under Claude Platform on AWS. Since this setting is not available in the Admin Console, she puts it in the local configuration file on her test machine.

Next she looks at sign-in through IAM Identity Center. `inferenceBedrockSsoRoleName` ("AWS SSO role name", string, since 1.6259.0) names the permission set that lets users run Claude in the account from `inferenceBedrockSsoAccountId`. Her existing permission set grants `bedrock:InvokeModel*`, which is what Bedrock needs. Claude Platform on AWS needs three different actions:

```text
aws-external-anthropic:CreateInference
sts:GetWebIdentityToken
sts:TagGetWebIdentityToken
```

She delivers the workspace ID and role name in an MDM profile, where they need no approval. From a bootstrap server, both would by default wait for user approval unless machine-scoped device management had set the server's address.